Before approving a trial, an investment banking director asks his associate a plain question: when an AI assistant produces a valuation using an outside provider's numbers, who does which part of the job?

The marketplace listing for the LSEG plugin states the split directly: "Claude handles the orchestration; LSEG provides the institutional-grade content." The listing gives four examples of the combined result. Users can build DCF (discounted cash flow) models with live yield curves, draft morning notes with real-time news, rebalance portfolios with current cross-asset pricing, and analyse deals with actual financing economics. For the director's team, the first and last examples are the closest fit. The associate adds the condition that goes with them: the plugin is designed for professionals with active LSEG data entitlements.